One identity provider application serves two kinds of sign-in on a self-hosted Claude Managed Agents server. An administrator registers it as a native ("public") application so that developers can log in from a terminal. That same registered application is also what people sign in through when they use the console on the server, once the remaining console sign-in setup is complete.